Letting a customer's own Claude organization cover the Claude usage inside your product isn't yet part of the standard Claude API. The capability is in beta, so its parameters, endpoints, and behavior can change, and it might not suit production use. It's called Linked billing and belongs to Claude Platform OAuth, which means it runs through an OAuth app registered for your product. To use it, send the beta header `user-profiles-billing-2026-10-01` on each request that carries `billing_policy`.